`elicitation/create` is the request that a Model Context Protocol (MCP) server uses to ask a user for information. In the 2026-07-28 specification, a server MAY issue it while processing a client request by sending an `InputRequiredResult` that contains the request. The example below is delivered inside `InputRequiredResult.inputRequests`, and the client's answer comes back inside `inputResponses` on the retried request.

```json
{
  "method": "elicitation/create",
  "params": {
    "mode": "form",
    "message": "Please provide your GitHub username",
    "requestedSchema": {
      "type": "object",
      "properties": { "name": { "type": "string" } },
      "required": ["name"]
    }
  }
}
```